Servers already configured in Claude Desktop, Cursor, Cline or VS Code can be brought into the MCP Inspector without retyping their JSON. The same holds for a server described by a registry `server.json` or by a Server Card. In all three cases, the alternative to hand-writing a catalog is the import feature of the Inspector's web client.